**An attestation in my Compliance API security posture data has `"state": null`. I've been treating that as inactive. Correct?**

It is the opposite. When the `attestation` object is present and its `state` is `null`, the attestation is in effect, exactly as with `in_force`. You will see the `null` state only on manual controls.

Those two values are the only ones that mean "in effect". Any `state` your code doesn't recognize should be read as not in effect, so an allow-list is the right test. In Python:

```python
def shown_attestation_in_effect(control):
    attestation = control["attestation"]
    return attestation is not None and attestation["state"] in ("in_force", None)
```

A `null` `state` is different from a `null` `attestation`, which means the response shows no attestation for that control.